# Choosing an authentication method for `AnthropicGoogleCloud`

The TypeScript client in `@anthropic-ai/google-cloud-sdk` authenticates to Claude Models on Google Cloud (Anthropic managed) with a Google bearer token. Which configuration fits depends on where that token comes from.

**The default Google credentials are the right ones.** Set up Application Default Credentials (ADC), for example with `gcloud auth application-default login`, and pass no auth options. Fetching and refreshing the token is left to the client.

**Different Google credentials are needed, such as impersonated ones.** Hand the client a `GoogleAuth` or `AuthClient` object from `google-auth-library`, through the `googleAuth` or `authClient` option, to override the default chain:

```ts
import { GoogleAuth } from 'google-auth-library';

const client = new AnthropicGoogleCloud({
  project: 'my-gcp-project',
  workspaceId: 'wrkspc_...',
  googleAuth: new GoogleAuth({ scopes: 'https://www.googleapis.com/auth/cloud-platform' }),
});
```

**The application already mints Google access tokens.** Supply a function as `bearerTokenProvider`, for instance `bearerTokenProvider: async () => myTokenSource.getAccessToken()`. The client calls it for every request.

**A gateway or proxy authenticates upstream on the caller's behalf.** Set `skipAuth` so that the bearer token is skipped. The option has no environment variable, and with an explicit `baseURL` no `workspaceId` is needed:

```ts
const client = new AnthropicGoogleCloud({
  baseURL: 'https://my-proxy.example.com',
  skipAuth: true,
});
```

When several token sources are available at once, a fixed order settles the choice. An explicit `bearerTokenProvider` comes first, `googleAuth` or `authClient` comes second, and ADC comes last.